**Once an app's MCP server is on our `allowedMcpConfigFlagServers` list, everything that app passes to Claude Code gets loaded, right?**

No, there are two limits. First, when the app passes a server that you listed, Claude Code skips any plugins handed to it with the `--plugin-dir` flag, so those plugins don't load. Second, the list doesn't override a managed MCP file: if your organization deploys `managed-mcp.json`, Claude Code rejects the app's `--mcp-config` servers regardless of what the list contains.

What the managed setting `allowedMcpConfigFlagServers` does is narrower than you expected. It lets an app such as Xcode start Claude Code with named MCP servers while `disableSideloadFlags` stays on, on Claude Code v2.1.359 or later.